`claude auth login` renews a Claude Code sign-in to an Enterprise Admin Console organization after that sign-in has ended. The developer runs it in their terminal and selects the organization:

```
claude auth login
```

VS Code has its own route: the developer clicks **Sign in again** in the chat tab and then selects the organization. When VS Code doesn't show **Sign in again**, the terminal command is the way to renew.